Drawing a map of code in any language is possible without understanding the language, by relying on structure. A legacy tree with build files for Maven, Gradle, npm, .NET projects, Go, Cargo, Python packages, Composer or others yields a tile per build module. Lacking those, tiles stand for source files, or for directories when the tree is too large. Once `/code-modernization:modernize-map` has run, `topology.json` takes over as the map's origin. The code-modernization plugin's live progress pane builds its map this way.